**New to this. Can someone show me a plain curl command to check on my Claude batch from the terminal?**

Put your batch ID in `MESSAGE_BATCH_ID` and your API key in `ANTHROPIC_API_KEY`, then run:

```bash
curl https://api.anthropic.com/v1/messages/batches/$MESSAGE_BATCH_ID \
    -H 'anthropic-version: 2026-10-21' \
    -H "Authorization: Bearer $ANTHROPIC_API_KEY"
```

This calls the Claude API's Retrieve a Message Batch endpoint, `GET /v1/messages/batches/{message_batch_id}`. The first header sets the API version to `2026-10-21`. The second passes your key as a Bearer token, in double quotes so that the shell expands the variable. A successful call returns HTTP 200 with a JSON `MessageBatch` object, and since the endpoint is idempotent you can rerun the command to poll for completion.